**Screenshots, files and page content in Claude's client-side tools**

When Claude drives a desktop or a browser through `/v1/messages`, the actions happen on your side. Screenshots and files stay in your own environment with the computer use tool (`computer`). Page content isn't retained by Anthropic beyond standard API handling with the browser use tool (`browser`), and Anthropic doesn't run its actions. Either tool is eligible for zero data retention. Only one of them is also HIPAA eligible, and that one is computer use; requests with the browser toolset aren't blocked, but HIPAA readiness doesn't cover them.